**When to run the report builder**

The report builder in the claude-api skill's `/claude-api hillclimb` workflow should run only after the round's eval runner has exited. While the runner is still appending results, the row for the variant under test reflects just the cases that have landed so far. The full viewer, `build-report.mjs`, badges this as a partial `N/M cases` run. The lite builder, `build-report-lite.mjs`, simply shows a lower case count. Neither partial report should be published.